**Users of my Claude API agent often go quiet for about 20 minutes, so I'm switching to hour-long caching. I have a system-prompt marker and the top-level field. Which one gets the `ttl`?**

Both of them. An explicit `cache_control` marker on a content block and the top-level `cache_control` field (automatic caching) each default to a 5-minute TTL. If you change only the top-level field, a 1-hour automatic entry ends up after a 5-minute marker, which breaks the rule that longer TTLs come first.

```json
{
  "cache_control": {"type": "ephemeral", "ttl": "1h"},
  "system": [
    {"type": "text", "text": "<static prefix>", "cache_control": {"type": "ephemeral", "ttl": "1h"}}
  ]
}
```

The 1-hour TTL doubles the write price. On Claude Fable 5.2, Claude Fable 5.1 and their Mythos counterparts, a `max_tokens: 0` keep-alive request on the 5-minute TTL is usually cheaper.